At a subscription company, a data steward notices that marketing and finance mean different things by the same metric. She wants one written definition in the catalog, and she also needs to see which datasets the finance team offers to others.

The Atlan plugin for Claude Code handles both jobs. Its glossary management covers glossaries, the terms inside them, and categories, so she can record a shared definition with a prompt like "Create a glossary term called 'Monthly Active Users' with a definition". Its data mesh operations cover domains, such as Finance, and data products. For her second question she types "List all data products in the Finance domain". Both requests go from Claude Code to her company's Atlan data catalog in natural language.